Can Claude view and edit files under zero data retention, known as ZDR? It can, with one qualification: Covered Models are subject to restrictions. The file reads and edits are carried out by a client-side tool, one that runs in the developer's own environment. That ZDR-eligible feature of Claude Platform is the text editor tool, given to Claude in the Messages API as `str_replace_based_edit_tool`.